**Where a shell command's error text appears (TypeScript Agent SDK)**

To find what a command wrote to standard error when Claude ran it through the `Bash` tool, look in the same place as its normal output. Both streams arrive interleaved in a single string, the `stdout` field of `BashOutput`. Code that checks `BashOutput.stderr` for the command's errors will miss them, because the TypeScript Agent SDK fills that field with the tool's own notices, a shell working-directory reset being one example.

```typescript
import type { BashOutput } from "@anthropic-ai/claude-agent-sdk/sdk-tools";

function split(out: BashOutput) {
  return { commandOutput: out.stdout, toolNotices: out.stderr };
}
```